**Q: My understanding is that the pptx skill in anthropics/skills wants something visual on every single slide, not just text. Correct? And what layouts does it suggest?**

Correct. Anthropic's pptx skill, Claude's instructions for PowerPoint decks, says every slide needs a visual element: an image, chart, icon or shape. Its reason is that text-only slides are forgettable.

Four layout options are listed:

- **Two-column:** text on the left, an illustration on the right.
- **Icon + text rows:** an icon in a colored circle, a bold header, and a description below.
- **2x2 or 2x3 grid:** an image on one side and a grid of content blocks on the other.
- **Half-bleed image:** a picture filling the full left or right side, with content overlaid.